The science worksheets of Anthropic's `k12-lesson-differentiation` skill differ by tier. The Below worksheet uses the same phenomenon and investigation as the At worksheet, with embedded scaffolds that fade across tasks: a structured observation sheet, a partial model template and a CER (Claim / Evidence / Reasoning) sentence support at header level. The At worksheet is the original lesson's worksheet, preserved or lightly reformatted, with a standard CER prompt. The Above worksheet keeps the same investigation and adds an extension prompt, plus CER with a counter-argument or rebuttal prompt.